**Q: I assumed the Moneytree plugin for Claude was only about big-picture totals and wouldn't help with small stuff like a creeping monthly charge. Is that so?**

That assumption doesn't fit what Moneytree's Claude marketplace listing says. Under the heading "Keep sight of the whole picture", the listing specifically includes small details in that picture, promising that you will "never miss the small things". The example it gives is close to yours: a subscription that quietly gets more expensive over time. By the listing's description, then, connecting Moneytree to Claude is meant to cover both the overall view of your finances and minor items such as a slowly rising subscription price.